**Which Claude for Government audit events show key, seat, and configuration activity**

An analyst watching for new or withdrawn API keys in Claude for Government should look in the Compliance API feed for `api_key.created` and `api_key.revoked`. Activity on seat allocations arrives as `seat_allocation.set` or `seat_allocation.tier_assigned`, and activity on the tiers themselves as `seat_tier.created` or `seat_tier.updated`. A change to an organization's capabilities configuration arrives as `org_config.capabilities_set`. The API groups these under Credentials, Seats and tiers, and Configuration respectively, and unfamiliar types should be forwarded as well.